**Q: Does the time I spend approving, plus a long file transfer, eat into the 180-second MCP tool timeout in Claude Desktop?**

Not in the case that v19.56994.1 changed. On 2026-12-22, that Claude Desktop release adjusted how the managed setting `mcpToolTimeoutSec` behaves when it is unset. For calls in the Claude tab to MCP servers that exchange files, the user's approval and the file transfers stopped counting toward the 180 seconds. Two limits remain. The server itself still has 180 seconds to answer, and the whole call can take up to an hour. The change was stated for an unset `mcpToolTimeoutSec`, for the Claude tab, and for servers that exchange files.